The name **API / Terraform read-only mode**, which claude.ai displays for Claude Tag read-only mode, is easy to misread. It does not make the Claude Tag API or Terraform read-only. What the mode limits is people making changes by hand in claude.ai and Slack. Scripts and Terraform configurations calling the API, a beta open only to Claude Enterprise organizations, are not limited by it.